Jonas is studying how Claude Code plugins work and asks how one could change which instruction files the model sees. He assumes the plugin must build the prompt text itself.

The agents-md mod, the built-in plugin that adds `AGENTS.md` files, shows otherwise. It hooks the `prompt.context` event, which hands a hook the instruction files behind `claudeMd` as entries of this shape:

```
{ path, kind, content, parent? }
```

The kinds are `managed`, `user`, `project`, `local` and `memory`, and the entries come in load order. The hook answers with the list changed; agents-md, for example, adds `AGENTS.md` files as `project` entries.

How the files reach the model is the engine's doing. The engine renders `claudeMd` from the answered files with its own preamble and framing, and it announces them by name.